**Q: I'm about to send my first fix to anthropics/terraform-provider-anthropic. Is there any paperwork to deal with before they'll take it?**

There is one step. Anthropic cannot accept a contribution to the Anthropic Terraform provider until you have signed its Contributor License Agreement (CLA). The prompt comes to you: when you open your first pull request, the CLA bot leaves a comment, and you sign by replying to that comment. The requirement applies once per contributor, so after you have signed on your first pull request, your later pull requests to the provider do not need a new signature.